**I assumed every Zoom SIP Connected Audio endpoint has an `:admin` scope, including assigning trunks and numbers. True?**

Not for all of them. Five endpoints show only a `:master` scope in the granular OAuth scopes reference of the partner-built Zoom plugin in anthropics/knowledge-work-plugins:

- Assign SIP trunks: `sip_connected_audio:write:trunks:master`
- Delete a SIP trunk: `sip_connected_audio:delete:trunks:master`
- List SIP trunk numbers: `sip_connected_audio:read:numbers:master`
- Assign numbers: `sip_connected_audio:write:numbers:master`
- Delete all numbers: `sip_connected_audio:delete:numbers:master`

Assigning trunks and assigning numbers are both on that list. Listing the trunks themselves is different: "List SIP trunks" uses `sip_connected_audio:read:trunks`, which is given in both `:admin` and `:master` forms.